Five kinds of system can be searched for a vendor's agreements, provided they are connected, and they are taken in a fixed priority order. The contract lifecycle management (CLM) system leads, followed by the customer relationship management (CRM) system, then email. Document storage such as Box, Egnyte or SharePoint follows, and chat tools such as Slack or Teams close the list. The order comes from the vendor-check skill in Anthropic's Legal Productivity Plugin.